**Q: Create Bundle call timed out. Safe to just resend?**

Not blindly. In Anthropic's beta Organization API, two Claude Tag Bundles are allowed to share the same `display_name`, so sending the Create Bundle request a second time creates a second Bundle rather than returning the first. Anthropic's API reference advises that after a timeout or a 5xx error you wait briefly, then list the Bundles before sending the request again. The list shows whether the first attempt already created the Bundle:

```
GET /v1/organizations/claude_tag/bundles
```

If the Bundle isn't there, resend the creation request:

```
POST /v1/organizations/claude_tag/bundles
```